A custom skill for Claude is an expertise package written by an organization, and it serves four main purposes. It codifies organizational knowledge by capturing a team's specific methodologies. It ensures consistency by applying the same standards across all interactions. It automates complex workflows by chaining multi-step processes together. It also helps maintain intellectual property by keeping proprietary methods secure. An organization with any of these goals is a good fit for building one.